File content for Claude Desktop's built-in Microsoft 365 connector comes from `*.svc.ms` and from the SharePoint domains of the organization's cloud. A firewall or proxy configured from an export made before v18.57950.1 (2026-12-08) lacked rows for those hosts, so administrators of third-party (3P) deployments needed a fresh export and had to enter the added rows. The list to export is the firewall allowlist in the Setup window.